**Q: My Downloads folder is a disaster. Can Claude clean it up on my actual computer?**

Yes, through Claude Desktop. In the unified Claude experience, which combines chat and Claude Cowork, you give Claude access to a folder in the desktop app, and it can read, organize, and create files there. Then ask "Organize my Downloads folder by file type and date," and you'll see the result in the folder itself.

Leave Claude Desktop open, because Claude reaches local files only while it is. By default, Claude asks before permanently deleting files in connected folders, though that protection doesn't cover computer use or files a task keeps for itself. Unified Claude is on Pro, Max, and Ultra plans, and on Team and Enterprise plans with **Chat and Cowork unified** turned on.